**A change that the Terraform plan does not show for Bedrock coordinators**

A Terraform plan misses one kind of outside change to a coordinating Managed Agents agent on Amazon Bedrock: an entry that refers to the agent itself being swapped for another agent outside Terraform. That entry is the fieldless `self` attribute. Its alternative is `agent`, which takes an optional `id` and an optional `version`. Both are entry forms of `multiagent.coordinator.agents` in the Anthropic Terraform provider's `anthropic_beta_bedrock_agent` resource.

```terraform
multiagent = { coordinator = { agents = [{ self = {} }] } }
```